A public library's catalog helper opens each request with about 1,500 tokens of shelving rules and branch hours. The team is comparing Claude Sonnet 4.6 with Opus 4.7 and sees reuse savings on only one of them.

The savings come from prompt caching, where the Claude API stores the prompt up to a `cache_control` marker. Storage happens only when that prefix reaches a per-model minimum, and these two models sit in different tiers:

| Minimum prefix | Models |
|---|---|
| 1024 tokens | Claude Opus 4.8, Claude Sonnet 5, Sonnet 4.6, Sonnet 4.5, Opus 4.1, Opus 4, Sonnet 4 |
| 2048 tokens | Opus 4.7, Mythos Preview, Haiku 3.5 |

At 1,500 tokens the library's prefix caches on Sonnet 4.6 but falls short on Opus 4.7. The shortfall produces no error, only `cache_creation_input_tokens: 0`. To cache on Opus 4.7, the prefix before the marker must be at least 2048 tokens.